A strategy lead at a smaller manufacturer faces rivals with far more plants and staff, and wonders how a company keeps pace without matching their headcount.

David Humphreys, CEO of TAMKO Building Products, described that position to Anthropic. He said the roofing maker competes against companies many times its size and has stayed competitive because it has used automation and data for 25 or 30 years. He presented AI as a continuation of that approach: "This is how we keep competing with scale." The specific contribution he credited to Claude is analysis. In his words, Claude lets TAMKO "analyze complexity in our manufacturing systems that would have taken many people years of work, if we could have done it at all."